**Uploaded through the API, now where do I see it in the browser?**

*My script created a file with the Files API, and I logged `wrkspc_01JwQvzr7rXLA5AGx3HKfFUJ` from the response header. How does that ID help me locate the file in the Claude Console?*

Translate the ID to a name, then switch to that workspace. The Workspaces page at `platform.claude.com/settings/workspaces` lets you look up which workspace name goes with the ID, and it lists the default workspace as well. With the name in hand, open Files at `platform.claude.com/files` and select that workspace in the workspace picker.

The same two steps apply to a request's other resources. Sessions, message batches, and skills can be tracked down from the `anthropic-workspace-id` value in just this way.